**Q: The S&P Global Sales/BD tear sheet is basically a dense one-page data sheet like any other tear sheet, right?**

No. The tear-sheet skill in the S&P Global plugin describes the Sales / Business Development version as its most narrative-driven type, one that "reads like a briefing memo, not a data sheet." Financials are still present, but they are simplified to scale and trajectory. It also isn't held to a single page. The default length is 1-2 pages, the skill's reference sets no strict convention on this, and it prioritizes readability over compression.